The owner of a bike repair shop linked his accounting tool weeks ago and uses it daily. A call from a plugin is refused, and he worries he will be told the tool is disconnected and asked to upload spreadsheets.

Anthropic's small-business plugin has a rule for this, because a connector can be registered twice. One entry is the owner's own. The other is the plugin's manifest copy, named `small-business:<manifest key>`, whose tools are prefixed `mcp__plugin_small-business_`. The plugin tells Claude to call whichever entry is authorized, and the owner's if both are. If the plugin copy refuses a call while the owner's entry is live, that does not mean "not connected". It is also no reason to take a skill's degradation path (its fallback route) or to ask for exports. The rule is written in `connector-neutrality.md` under "One connector, two registrations".